Before deploying a static Claude API key to Claude Desktop on 3P (third-party inference), an administrator should create it in a Claude Console workspace that serves no other purpose. Two things make this necessary: each device carries a copy of the key, and files uploaded to a Console workspace are accessible to every API key of that workspace. The key then goes in the **Claude API key** field, which corresponds to `inferenceAnthropicApiKey`, a string setting that Claude Desktop has supported since 1.8089.0.